`expires_in_seconds` is an upload parameter of the Claude Files API that determines when a file expires. It takes a whole number of seconds, counted from the moment of upload. The smallest accepted value is 3,600 (1 hour) and the largest is 7,776,000 (90 days). The expiry is fixed once the upload is made and can't be changed later.